**Enterprise Managed Auth**

Enterprise Managed Auth is how a remote MCP server supports auto-connect in Claude. With it, the server's authorization server accepts identity assertions in place of an interactive OAuth consent step. An assertion can come from the customer's identity provider or from Claude. Auto-connect means that an organization connects its users to the server without showing them a consent screen.